The founder of a three-person startup tracks errors in Sentry but hasn't paid for any extras. She asks whether an agent can still fix her bugs, and whether reviewers will be able to tell what it had to work with.

The sentry-autofix quickstart in anthropics/claude-quickstarts requires a Sentry organization, which she has. It does not require Seer, the paid add-on that supplies root cause analysis. When Seer is available, the Claude Managed Agents session reads that analysis along with the stack trace through the Sentry MCP server. Without Seer, the agent works from the stack trace alone and says so in the pull request. She can therefore run the quickstart on her organization as it is, and whoever reviews the fix will see that no Seer analysis went into it.